**Q: I've sold software to general counsel for years, and vendor reputation often decides the deal. Did that play into Wordsmith's choice of Claude?**

It did, according to Wordsmith CEO Ross McNairn. Wordsmith sells AI legal technology to in-house legal teams, and Anthropic's case study says Claude's trustworthy brand proved critical for risk-conscious legal departments, making it "a much easier sell" in McNairn's words. He said Claude is trusted by lawyers "because of how seriously they take the ethical components." The case study adds that the lack of controversy and the strong ethical stance made Claude easier to sell to risk-averse legal departments.